**The `tools` field for agent team teammates**

The `tools` list in a subagent definition limits what a Claude Code agent team teammate spawned from that definition can use. Read, Write, and Edit are added when the definition has persistent memory enabled. An in-process teammate, one viewed through the agent panel rather than in its own pane, also gets `SendMessage`. In a session that has the Task tools, that in-process teammate receives `TaskCreate`, `TaskGet`, `TaskList`, and `TaskUpdate` as well. Agent teams are an experimental Claude Code feature that requires `CLAUDE_CODE_EXPERIMENTAL_AGENT_TEAMS=1`.